Claude's grant options chart on Claude.ai takes four spreadsheet columns and encodes them as position, size and color on a single chart, which keeps all the tradeoffs in view at once. Long shots, meaning big awards with low odds, cluster in the upper-left. Safe bets, meaning smaller awards with better odds, cluster in the lower-right. The distance between those two corners is where the user's submission strategy sits.